A freelance brand designer named Tomás, who has a Max plan, works in Claude Design and had always picked Claude Haiku 4.5. After the end of October 2026 his usual choice was gone, and he wanted to know which model had taken its place.

The replacement is Claude Haiku 5.5. On October 29, 2026, Haiku 5.5 took over from Haiku 4.5 in the model selector, the menu where a person chooses the model that answers. This swap happened in chat, Claude Cowork, and Claude Design for Free, Pro, and Max subscribers, including in Claude Desktop and Claude Mobile. People whose selected model was Haiku 4.5 were moved to Haiku 5.5 by Claude, so if Tomás had Haiku 4.5 selected, he is already on its successor. The change left Haiku 4.5 untouched in Claude Code, Team and Enterprise plans, and Claude Platform (API).